**People keep saying "progressive disclosure" about Agent Skills. What does it mean in practice?**

It means Claude takes in a Skill's content in stages, as the task demands, instead of all at once. There are three stages:

1. **Metadata**, the Skill's `name` and `description`, is always loaded at startup.
2. **Instructions**, the body of `SKILL.md`, load when the Skill is triggered by a matching request.
3. **Resources**, the bundled reference files and scripts, are accessed as needed.

The effect is that only relevant content occupies Claude's context window at any given time. With a spreadsheet Skill and a PDF Skill both installed, a PDF request brings in the PDF Skill's instructions, while the spreadsheet Skill is still represented only by its name and description.